**Q: What draws the video frames on screen in a Linux Zoom SDK app, and does it change between Qt and GTK?**

It does change. According to the Qt vs GTK comparison in the Zoom plugin's "SDK Wrappers and GUI Integration" guide (Anthropic's knowledge-work-plugins repository), Qt apps render Zoom video with QPainter / QImage, and GTK apps render it with SDL2 / Cairo.

The guide's sample code follows that split. Its Qt callback converts each raw YUV frame into a `QImage` with `convertYUV420ToRGB` before passing it to the video widget. Its GTK `VideoRenderer` class hands the YUV data to `SDL_UpdateYUVTexture`, letting SDL handle the conversion, and then calls `SDL_RenderClear`, `SDL_RenderCopy` and `SDL_RenderPresent`.